# Multi Round-Trip Requests in MCP: how a server asks for more input

The Model Context Protocol (MCP) specification version 2026-07-28 introduced Multi Round-Trip Requests (MRTR). In this pattern, a server that lacks information to finish a client request replies with an `InputRequiredResult`, a result saying more input is needed. MRTR replaced server-initiated requests, which are no longer supported, so the change is breaking.

Only three client requests can receive this kind of reply: `prompts/get`, `resources/read` and `tools/call`. On every other client request, a server MUST NOT answer with an `InputRequiredResult`.

A `tools/call` exchange shows the sequence, and the other two requests follow it identically:

1. The client sends `tools/call` with id 1.
2. The server needs something from the user, so it returns an `InputRequiredResult` for id 1 that carries, for example, an `ElicitRequest` and a `requestState` string. The initial request is now terminated.
3. The client prompts the user and collects the answers.
4. The client sends `tools/call` again with id 2, adding `inputResponses` (here an `ElicitResult`) and the `requestState`.
5. The server reconstitutes its state, completes execution and returns the `CallToolResult` for id 2.

The change of id is required. Because the first call and the retry are independent requests, their JSON-RPC `id` values MUST differ.

That independence is what lets the server hold no state between steps. Whatever context it will need later goes into `requestState`, and the client hands it back on the retry. A server processing the retry needs nothing beyond what the retry request itself contains, so deployments need neither a storage layer shared across server instances nor stateful load balancing.